Checkout.com is a plugin listed in the Claude marketplace on claude.com. Its listing sums up its job in one line: "Investigate, troubleshoot, and understand payment operations." A user adds it through the listing's "Add to Claude" link, which opens in a new tab. The listing's description calls the integration the Checkout.com MCP and presents it as a way to reach documentation, guidance and operational tools in natural language.